Five minutes before a meeting, a portfolio manager is handed a preview of a holding's upcoming results and needs to know where to look for what. Reports built from the template in S&P Global's earnings-preview-beta skill, part of its plugin in anthropics/financial-services, follow a fixed order. Page 1 is the cover and the thesis. Page 2 carries the consensus estimates, the themes and the recent news. Pages 3-5 hold the charts and tables, numbered sequentially as figures, under the heading "Financial & Competitive Analysis". The report closes with "Appendix: Data Sources & Calculations". Short on time, the manager can read page 1 for the argument, turn to page 2 for the numbers the market expects, and use the appendix to check where a particular value came from.